**Q: I just installed the Zoom plugin for Claude and the Zoom MCP server isn't showing up in my client at all. Where do I start?**

The plugin's troubleshooting guide, in the anthropics/knowledge-work-plugins repository, gives three steps for a Zoom MCP server that does not appear in the client. Begin by confirming that the plugin is enabled. Next, confirm that the environment variable `ZOOM_MCP_ACCESS_TOKEN` is set. If it is missing, set it to your access token:

```bash
export ZOOM_MCP_ACCESS_TOKEN="YOUR_ACCESS_TOKEN"
```

Finally, restart Claude Code. The MCP server is bundled with the plugin, and restarting Claude Code makes that bundled server restart too.